**Where the advisor tool runs and how to opt in**

Developers on the Claude API, on Claude Platform on AWS, or on Claude Models on Google Cloud (Anthropic managed) can have a lower-cost executor model seek guidance from a stronger advisor model. All three platforms offer this advisor tool as a beta. Because of that beta status, a request has to opt in by carrying a beta header, and the value to send is `advisor-tool-2026-03-01`.